**`thinking: { type: "disabled" }` on Claude Opus 5**

`thinking: { type: "disabled" }` turns thinking off on Claude Opus 5, where it is otherwise on by default. The Claude API accepts the setting only when `output_config.effort` is `high` or lower. Combining it with `xhigh` or `max` returns a 400. These TypeScript request properties form an accepted pair:

```typescript
thinking: { type: "disabled" },
output_config: { effort: "high" },
```